**I'm writing a parser for the Compliance API user preferences response before my key arrives. What shape should I expect?**

Expect a `data` array alongside `has_more` and `next_page`. Each record nests the member under `user` (with `id` and `email_address`) next to `conversation_preferences` and `cowork_global_instructions`, the instructions saved in claude.ai and Cowork respectively. The endpoint is in beta, serves Claude Enterprise organizations only, and needs a Compliance Access Key with `read:compliance_user_data`.

```bash
curl --fail-with-body -sS \
  "https://api.anthropic.com/v1/compliance/organizations/91012d09-e48b-438e-a489-1bebfd8fa6f9/user_preferences" \
  -H "x-api-key: $ANTHROPIC_COMPLIANCE_ACCESS_KEY" \
  -H "anthropic-version: 2026-10-21"
```

```json
{
  "data": [
    {
      "user": {
        "id": "user_01WxYzAbCdEfGhJkMnPqRsTu",
        "email_address": "priya@example.com"
      },
      "conversation_preferences": "Keep answers brief and cite sources.",
      "cowork_global_instructions": null
    }
  ],
  "has_more": false,
  "next_page": null
}
```